**An old tutorial asks for a number the model doesn't use**

Following a blog post written for an earlier Claude model, Sam is wiring up a deobfuscation helper for suspicious scripts. The post tells readers to pick a fixed number of tokens for reasoning, and Sam has stalled trying to choose a good figure for Claude Mythos 5, which his verified employer has access to.

The post describes extended thinking, the manual mode in which a developer sets `budget_tokens`. That mode belongs to earlier Claude models. The thinking mode of Claude Mythos 5 is adaptive and always on: the model decides for itself how much to think.

Sam can skip that step of the tutorial. His lever on `claude-mythos-5` is the effort parameter, which steers adaptive thinking and defaults to `high` on the Claude API. He only has to decide whether that default suits his scripts.